**Worked Example: A Leaky Faucet and the Thumbtack Plugin for Claude**

Suppose a homeowner has a faucet that leaks and has added the Thumbtack plugin to Claude. The case below follows the path that the plugin's marketplace listing describes. "Pros" means home service professionals.

1. **Check that the job fits.** The plugin covers questions about home repairs, maintenance or improvements, and a leak is a repair. Leaky faucets are also one of the two examples that Thumbtack names, the other being landscape design, when it says that it has pros for every home project.

2. **Ask the question.** The homeowner asks in Claude about the leaking faucet. Asking about a project is how users get matched with local pros.

3. **Browse the recommendations.** According to the listing, the user can look through recommendations within the conversation. The plugin has four tools: `Search_home_service_pros`, `filter_home_service_pros`, `get_reviews_for_pros` and `get_category_recommendations`. Their names refer to searching for pros, filtering them, getting reviews for them and getting category recommendations. The listing does not say which tool runs at which step.

4. **Connect with a pro.** The last move is to connect with what the listing calls "the right pro". Thumbtack's claim is that this makes the step from project planning to hiring easier, without leaving the conversation.

A homeowner planning a landscape design instead of a faucet repair would begin the same way, with a question in Claude about the project.